**Q: I've run plenty of cron jobs that swallow an error and log success anyway. How does the Claude Cookbook's scheduled repository reviewer avoid that?**

Each review run catches `ResultError` around its call to `run_review`, the function that runs one review pass. It prints one `REVIEW-CYCLE-INCOMPLETE` line and re-raises, so the run stops instead of continuing to a success line. The pattern looks like this:

```python
try:
    outcome = await run_review(
        repo=repo, label=label, prompt=prompt,
        schema=schema, max_turns=max_turns,
    )
except ResultError:
    print("REVIEW-CYCLE-INCOMPLETE")
    raise
```

The Claude Agent SDK for Python raises `ResultError` when a run exceeds `max_turns` or `max_budget_usd`. A killed CLI process escapes this catch and prints no failure line, though it still exits non-zero. One notebook cell, which induces a failure on purpose, catches the error without re-raising.